A Claude Code subagent is an isolated Claude instance that has its own context window. Once Claude spawns it, the subagent works independently to read files, explore code or make changes. When the task is complete, only the relevant results go back to the main conversation. Anthropic compares subagents to the browser tabs of a Claude Code session, "a place to chase a tangent without losing the main thread."